Pattern matching that "should obviously work" catches nothing in a hiking-trail guide generator: the developer tests each item from the agent's feed directly against the message class, and the preview pane stays blank. In the C# SDK for Claude Managed Agents (beta), the concrete type sits behind `.Value`. That applies at two levels. Each item from `stream.Enumerate()` is switched on through `e.Value`, and each content block of a `BetaManagedAgentsAgentMessageEvent` is unwrapped through `b.Value` before filtering for text.

```csharp
using var stream = await client.Beta.Sessions.Events.WithRawResponse.StreamStreaming(session.ID);
// send the user message here, after the stream is open

await foreach (var e in stream.Enumerate())
{
    switch (e.Value)
    {
        case BetaManagedAgentsAgentMessageEvent message:
            foreach (var text in message.Content.Select(b => b.Value).OfType<BetaManagedAgentsTextBlock>())
                Console.WriteLine(text.Text);
            break;
    }
}
```

`OfType<BetaManagedAgentsTextBlock>()` passes over blocks of other types. A full loop also needs cases for tool calls and for idle and terminated events.